**Anthropic's lawyers only hooked Claude up to Google Drive, right? That's the one integration I remember.**

Google Drive was one of four. As of Anthropic's December 8, 2025 article about its legal team, the team used MCP (Model Context Protocol), which lets information from other systems be pulled into Claude, to connect Claude to Google Drive, JIRA tickets, Slack messages and Google Calendar. Google Drive may stand out because it featured in the team's privacy impact assessment workflow, where Claude was connected to a folder of previous assessments. Anthropic's article says that bringing in information from all of these systems surfaces the right context at the right time.